A hackathon team building a campus-events bot decides to skip cluster identity setup and asks what work that leaves them when connecting Claude to their MCP server on Kubernetes.

The Anthropic Helm chart for MCP tunnels on Claude Platform (research preview, access by request) supports a manual path with no programmatic access, meaning no Workload Identity Federation. The team handles the credentials itself in four steps:

1. Get the tunnel token from the Claude Console.
2. Generate a certificate authority (CA) and a server certificate.
3. Register the CA in the Console.
4. Supply the credentials to the cluster as Kubernetes Secrets.

Besides `helm` and `kubectl`, this path uses `openssl` version 1.1.1 or later. It starts from a tunnel created in the Console. Programmatic access, which automates these steps, remains the recommended option.